`notifications/cancelled` in Model Context Protocol (MCP) version 2026-07-28 targets a request that SHOULD still be in flight, meaning not yet finished. Timing is not guaranteed, however. Because of communication latency, the notification MAY arrive after the request has already finished, and that possibility always exists. The notification itself indicates that the request's result will be unused and that associated processing SHOULD cease.